Ever since a ski resort linked its own Claude organization to a snow-report writer, the resort's traffic has kept climbing on the developer's screen while the cost beside it hasn't moved. She suspects a broken report.

The Claude Console User profiles page is behaving as designed for Claude Platform OAuth linked billing (beta). A request that the linked customer pays for raises **Requests** and **Tokens** and contributes nothing to **Your spend**. That figure is the app owner's own cost for the profile's requests, measured before Anthropic applies any credits.

The flat number therefore says nothing about the resort's bill. The page displays neither what the customer paid nor the customer's rates, so she can't read the resort's charges from it.